# Choosing how Claude Tag behaves in Slack channels with guests

Claude Tag brings Claude into Slack: people tag @Claude in a conversation and it takes on work with the organization's tools. It is in beta on Team and Enterprise plans. A channel that includes Slack guests is handled through its own setting, **Allow Claude to respond to guests**, which settles two questions. The first is whether Claude answers in that channel at all. The second is how much access it has when it does answer.

| Option | Does Claude reply? | Access it runs with |
|---|---|---|
| **Restrict** (default) | No | Claude is blocked from the channel entirely |
| **Channel only** | Yes | Channel-only access while a guest is present |
| **Allow** | Yes | The full access configured for it |

**Keep Restrict** if Claude should stay out of guest channels altogether. Because Restrict is the default, an organization that never changes the setting gets this behavior.

**Pick Channel only** if the people in the channel should get replies from Claude, but Claude shouldn't bring its full configured access into the conversation. The narrower access applies for as long as a guest is present.

**Pick Allow** if the channel should work the way any other channel does. Claude responds, and the presence of a guest doesn't reduce the access that was configured for it.

Before planning a change to what Claude can reach, check who has the authority to make it. Setting up Claude Tag's access and channels is limited to an organization's Primary Owner or Owner, and the Admin role can't do it. The same two roles are the ones that opt an organization in when it moves from the earlier Claude in Slack to Claude Tag.